Checking on a running task from a different device is possible in Claude Cowork when the work continues in the background instead of relying on an open Claude Desktop app. A session in the cloud provides this, so if Claude seems to have stopped on such a task, the user should open the session from any device and look at its progress. A local session, by contrast, may have ended after the app was closed or the computer slept. Both kinds exist in the legacy setup with separate **Chat** and **Cowork** options.